Two different events leave the same score of zero on a baseline case: the harness failed, or the grader ruled against the output. Only the second kind stays in the scored denominator, so before the first round of `/claude-api hillclimb` all zeros in the eval of the Claude-powered app are sorted, and those caused by the harness are removed. The evidence for sorting them is the runner's failure record, which may be a per-case error field or an errors sidecar.